"How Anthropic secures its agents" is an Anthropic webinar that was scheduled for January 20, 2027, from 11:00 AM to 12:00 PM PT. Its two speakers were listed as John Lopus and Liam Plambeck. The session was to show how Anthropic secures AI agents both in its products and in its own engineering, and then to turn that material into concrete steps that attendees could apply to their own agents.